**Task status values in MCP Tasks**

Status metadata is part of every task in MCP Tasks, the Model Context Protocol extension for asynchronous operations. The status takes one of five values: `working`, `input_required`, `completed`, `failed` or `cancelled`. A task can also carry status messages, which are optional. Together the status and the messages let an MCP client see how a long-running operation is progressing while it waits for the final result.